**Counting tokens, calls or seconds in a Claude agent**

There are three ways to measure that a Claude API agent task has gone on too long, and each has an externally enforced stop paired with a signal the model can see. To count tokens, the API enforces `max_tokens`, and a task budget serves as the signal. To count model calls, your code enforces a turn cap, with a last-call message as the signal. To count seconds, your code enforces a timeout, while a clock shown to the model is the signal.